Developers looking for working TypeScript to study in Claude Managed Agents can pick a reference example by task. For halting an agent, one example watches for `span.model_request_start`, interrupts immediately on seeing it, keeps reading events to idle, and finishes with a check through `sessions.retrieve()`. That example is `interrupt.ts`. For answering permission requests, where a tool-use event marked `'ask'` is met with a `user.tool_confirmation` reply, the example to read is `tool-permissions.ts`.